**A conversation about the missing undo command**

Priya was adding file format conversion to an internal Python service, using Claude Opus 5.6 and the text editor tool, the tool that lets Claude view and change text files through the Messages API.

"An old tutorial lists `undo_edit`," she said. "Can I count on it if a conversion goes wrong?"

"Not with `text_editor_20250728`," Tomás answered. "The command was in the first release, `text_editor_20241022`, which came out on October 22, 2024 with Claude Sonnet 3.5, now retired. That version offered `view`, `create`, `str_replace`, `insert` and `undo_edit`."

"The tutorial mentions Claude Sonnet 3.7."

"Then it probably used `text_editor_20250124`. That one was optimized for Claude Sonnet 3.7 and could do exactly what the previous version did. It was logged on March 13, 2025, when the tool got standalone documentation."

"So when did undo disappear?"

"April 29, 2025. `text_editor_20250429` was released for Claude 4. It removed `undo_edit`, retained the remaining capabilities, and updated the tool's name to reflect its `str_replace`-based architecture."

"And the July version didn't restore it?"

"No. The July 28, 2025 release fixed some issues and added the optional `max_characters` parameter. Apart from that it was identical to the April version. Copy each file before Claude edits it." He showed her a helper:

```python
import os
import shutil
import uuid

def backup_file(file_path, backup_dir):
    """Create a backup of a file before editing."""
    # Keep backup_dir outside the directories that Claude can edit
    backup_name = f"{uuid.uuid4()}-{os.path.basename(file_path)}"
    if os.path.exists(file_path):
        return shutil.copy(file_path, os.path.join(backup_dir, backup_name))
    return None
```

Priya set `backup_dir` to a folder outside the directories that Claude could edit and called the function ahead of every write.